A Microsoft Entra application, created for this job alone, is the identity through which the Claude Security GitHub Action signs in on Microsoft Foundry. When it is made with the CLI, its service principal is created too, with `az ad sp create`. The application gets one federated credential for each full OIDC subject (`<subject>:pull_request`, and `<subject>:ref:refs/heads/<branch>` for each branch of a scheduled or manual scan), with issuer `https://token.actions.githubusercontent.com` and audience `api://AzureADTokenExchange`. Its IDs are saved as the variables `AZURE_CLIENT_ID` and `AZURE_TENANT_ID`.